**An unset `prefix_mismatch_behavior` and failing thinking blocks**

Leaving `prefix_mismatch_behavior` unset was the condition of every request in Anthropic's October 2026 prompt cache tests. Each request sent an earlier thinking block back, and the API let the failing thinking blocks through, so it accepted the system prompt edits. That acceptance is not guaranteed elsewhere: on the Claude API, the same edit on a request that returns an earlier thinking block can get a 400 error on Claude Fable 5.1, Claude Opus 5.5, Claude Sonnet 5.5, and Claude Haiku 5.5.